One object in the `tools` array is enough to attach the whole built-in toolset to an agent in Claude Managed Agents (beta header `managed-agents-2026-04-01`). That object can carry toolset-wide defaults in a `default_config` object and adjustments for individual tools in a `configs` array. The platform recognizes it as the built-in agent toolset by its `type`, which must read `agent_toolset_20260401`.

```json
"tools": [
  {
    "type": "agent_toolset_20260401",
    "default_config": { "enabled": true, "permission_policy": { "type": "auto" } },
    "configs": [
      { "name": "bash", "enabled": false },
      { "name": "web_fetch", "enabled": false },
      { "name": "web_search", "enabled": false }
    ]
  }
]
```